The copywriter model for an online pet-food shop is evaluated on cases tagged `dog`, `cat` and `bird`. A developer wants the pass rate for held-out cat cases alone, and starts drafting a script that would count those rows and check them against the report's percentage.

Claude Platform's hillclimb `report.html` already gives that number. Aggregates are computed from the example results at render time, so the `% (n/N)` figure always matches the rows listed, including under a split filter or a tag filter. The cases only need their labels in the hillclimb state schema (v2):

```json
{
  "id": "cat-kibble-07",
  "prompt": "Describe a salmon kibble for senior cats.",
  "split": "test",
  "tags": ["cat", "dry-food"],
  "results": {}
}
```

`split` takes `"train"`, `"val"` or `"test"`. The `tags` list is ordered: `tags[0]` is the key that rows are clustered by, and further entries act as secondary filters.